**Q: Am I right that Wiz uses Claude in its own AI platform too, and not only as a coding tool for engineers?**

Correct. Anthropic's Wiz customer story says that the partnership between the two companies runs across several layers. One layer is engineering work, where Wiz's team uses Claude Code, for example to migrate the Python library pypdf to Go. Another is the cloud security company's broader AI platform, which is built on Claude models accessed through Amazon Bedrock. That platform includes the ASKI agentic platform and the Mikaii assistant.